A release engineer closes a full-screen security scan and sees that the command exited with 0. He is about to tell his team that the code is clean.

The exit code does not say that. For the `claude-security --tui` command of the Claude Security plugin for Claude Code, it describes whether the scan ran and finished:

- Exit code 0 means the scan is complete, or it had nothing to scan. Findings do not change this code.
- Exit code 1 means the scan is not complete.
- Exit code 2 means no scan started.

A scan that confirmed critical flaws can therefore still exit with 0. When the view closes, the command prints a summary and the paths of the report files, and those are what the engineer should read before he writes to the team.